An IT technician at a home-services company is writing an inventory of what each Claude add-on brings with it. For the plugin the dispatch team wants for their GoHighLevel to-dos, he needs the name of its connection and the address it talks to.

Task Manager for GoHighLevel, listed in the Claude marketplace, includes a connector called Makebox Ghl. Its entry under "What's included" reads "Connects to mcp.makebox.ai", so that is the address he records. The connector ships alongside the plugin's seven skills, such as add-tasks, find-tasks and plan-my-day. His inventory line therefore lists the plugin Task Manager for GoHighLevel, the connector Makebox Ghl, and the host mcp.makebox.ai.